**Q: I'm new to Terraform and trying out Anthropic's provider. Once I look up a workspace with the `anthropic_beta_workspace` data source, what information do I get back?**

You get eleven read-only attributes, which are values the Anthropic Terraform provider reads from the Workspace rather than values you set on the data source. In alphabetical order they are `archived_at`, `compartment_id`, `created_at`, `data_residency`, `display_color`, `external_key_id`, `id`, `inference_data_privacy`, `name`, `tags` and `user_profile_id`. Most are strings. The exceptions are `tags`, a map of strings, and `data_residency` and `inference_data_privacy`, which contain nested attributes. Terraform reads `inference_data_privacy` only if `efs-2026-10-01` is in `betas`. You pick the Workspace to read with the required `workspace_id` argument.